Headings, lists and bold text in a prompt or reply can be written into a hillclimb transcript as markdown, because the Claude API skill's v2 state schema defines message text that way for system, user and assistant turns. That text belongs in the `content` string of a `Turn`. Extended thinking from the assistant is kept apart so the report can collapse it, and the optional string that carries it is `thinking`.